`/claude-api build-eval` sets a specific quality bar for what it produces: the eval should be usable for deploy decisions. The command belongs to the `claude-api` skill, and an eval here means example inputs, a way to run a Claude-powered app on them, and a way to grade the outputs. A team that rewrites a prompt or migrates to a new model should be able to consult the results when choosing whether to ship.